**Q: Is Claude supposed to tell me when the data behind a Common Room account plan is weak?**

A: Yes, the Common Room plugin's `generate-account-plan` command asks for exactly that. Right after its output template, the command gives Claude two instructions: "Ground every insight in actual data. Flag explicitly when data is thin or unavailable." The first ties each insight in the plan to real data about the account, such as signals, CRM data or activity records. The second requires gaps to be stated openly in the plan, both where some data exists but is thin and where none is available at all.